**Giving batched prompts access to your own data**

A developer at a bicycle retailer drafts replies to a large backlog of customer emails with Claude. Many customers ask about stock levels, which live in the shop's own inventory system, and he has been pasting the whole stock list into every prompt.

In the Claude API's Message Batches API, each request's `params` takes an optional `tools` array that defines tools the model may use. He can describe his inventory lookup there as a client tool, meaning one that his own code runs. The response may then contain `tool_use` content blocks, each holding input that the model generated. He runs the lookup with that input and can optionally hand the outcome back to the model in a `tool_result` content block. The model is not obliged to call the tool. Server tools, such as web search, behave differently.